Priya runs IT for a coding club and has to prepare a dozen laptops for a workshop on building agents with Claude. She wants the install list settled before anyone arrives, and some of the machines have an older Node.js version left over from last year.

The workshop will use Anthropic's Claude Agent SDK demos repository, which has two prerequisites. The first is a runtime: Bun, available from https://bun.sh, or Node.js 18+ as the alternative. A laptop with a Node.js version below 18 needs an upgrade or a Bun install. The second is an Anthropic API key, which is available at https://console.anthropic.com.

Each demo also has dedicated setup instructions in the README of its own directory, so Priya checks the one the workshop will use. Running on laptops suits the demos, which are intended for local development only.